A school timetable builder written in PHP hops from Claude Fable 5.2 to another model and back. Fearing rejected requests, its developer maintains two transcripts per session, one with the reasoning scrubbed out, and syncing them causes bugs.

One transcript is enough. Send the whole conversation on every turn: the Claude API itself drops the thinking blocks that the current model can't read, does not bill them, and lets the request succeed.

To see what was removed, add the `thinking-binding-controls-2026-08-01` beta header. The response then lists every dropped block in a top-level array, whose name depends on the language:

| Where | Name |
| --- | --- |
| API response | `input_transformations` |
| PHP, Java | `inputTransformations` |
| C#, Go | `InputTransformations` |

This developer reads `inputTransformations` and deletes the second transcript.